**Where memory stores take `managed-agents-2026-04-01`**

Memory store requests name a beta, an identifier for an experimental API, and on the Claude API that name is `agent-memory-2026-07-22`, which replaces `managed-agents-2026-04-01` there. A developer porting memory store calls to another platform can meet the reverse choice, with `managed-agents-2026-04-01` expected in place of the agent memory beta. This is the case on Claude Managed Agents for Amazon Bedrock.